**Q: My assumption has always been that any GET route falls under a `Get*` IAM action. For environments on Claude Platform on AWS, does `GetEnvironment` cover every GET below `/v1/environments/{id}`?**

All but one. `aws-external-anthropic:GetEnvironment` authorizes four read routes: the environment itself and three views of its work items.

```text
GET /v1/environments/{id}
GET /v1/environments/{id}/work
GET /v1/environments/{id}/work/{work_id}
GET /v1/environments/{id}/work/stats
```

The exception is `GET /v1/environments/{id}/work/poll`. Despite its HTTP method, that route belongs to `ProcessEnvironmentWork`, the action that lets self-hosted sandbox workers poll for and handle work items. A principal holding only `GetEnvironment` can list work items, open one, and read the stats, but it cannot poll for work.